Aisha leads four engineers who build a library catalogue system. She has three kinds of guidance for Claude Code: conventions that the whole team follows, reminders about her own half-finished refactor, and habits that she wants in every repository she opens. Keeping them together would push her personal notes onto her teammates.

Claude Code supports multiple CLAUDE.md files, the files that Claude reads automatically in future conversations, each with a different scope:

- **Project:** checked into git and shared between engineers.
- **Local:** not checked into git, and meant for one person's particular notes to Claude.
- **User:** used across all projects.

Aisha puts the team conventions in the Project file so that all four engineers get them through git. Her refactor reminders go in the Local file, which stays out of git. The habits that she carries from one repository to the next go in the User file.